Marta runs operations at a mid-sized logistics firm, and she has been asked to shortlist tools that let staff ask questions against what the company already knows and then get things done with it. Her company uses Claude, so she starts with the partner products in the Claude Marketplace.

One entry there is Glean. Its listing describes Glean as a "context platform for enterprise AI" and marks it as powered by Claude. The listing sums up the offer in one line: "Turn company context into answers and action with Glean Assistant and Glean Agents." Marta's two needs map onto those two products. Glean Assistant covers the answers, and Glean Agents cover the action. If she wants to pursue it, the listing has a "Request to buy" option.